**I've had `CLAUDE_CODE_CONNECT_TIMEOUT_MS` in my shell profile for ages. I changed the value today and Claude Code behaves exactly the same. Why?**

That variable was removed in Claude Code v2.1.186 and is now a no-op, so no value you give it has any effect. It used to set a separate timeout for the connect, TLS, and response-header phase of a streaming API request. Use `API_TIMEOUT_MS` in its place:

```bash
export API_TIMEOUT_MS="1200000"
claude
```

If what you care about is specifically the response-header phase of a streaming request, the variable to look at is `CLAUDE_STREAM_FIRST_BYTE_TIMEOUT_MS`. You can delete the old line from your profile.